Handing Claude Code an entire project of one's own, rather than a single ticket, is the step that separates two Anthropic workshops. Carrying one ticket through to a reviewed pull request is the work of Claude Code, Level 1. The whole-project handoff, with Claude Code experts present on the call to take questions and get stuck participants moving again, belongs to Claude Code, Level 2.